**When sessions share the identity that reads the secrets**

A platform owner's self-hosted Agent Proxy for Claude Code already fetches tokens from AWS Secrets Manager. Now her developers want sessions to call AWS services as the proxy's own cloud identity, and she assumes the two uses stay separate.

They don't. With an `identity: aws_credentials` entry, sessions' calls use the same identity that reads those secrets. She should apply the proxy's AWS limits for cloud identity, and keep Secrets Manager and other risky hosts out of that entry.

Google Cloud works the same way. With an `identity: gcp_access_token` entry, sessions' calls use the identity that reads Secret Manager values. There she would apply the Google Cloud limits, and keep Secret Manager and other risky hosts out of the entry.